**Which Claude Desktop versions run plugin hooks on the SSH host**

Plugin hooks run on the remote host in an SSH remote session when both the device and the host use macOS or Linux and the Claude Desktop version is high enough. Version 7.37095.0 or later copies the plugin's `hooks` directory with the plugin, even for plugins that users added on their own. Version 20.3155.0 or later also sends and runs the hooks declared in the plugin's manifest.